**Keeping advice for subagents when the main model outranks the advisor**

You may want Claude Code subagents to keep getting advice even though the main model of the session gets none. Leaving the lower-ranked advisor selected does that: any subagent whose model the advisor can advise goes on using it, with the caveat that token use may rise. If you want the main model covered too, close the ranking gap from either side by moving to a lower-ranked main model or by choosing a higher-ranked advisor model.